**If I use append-system-prompt once in Claude Code, it changes Claude's role and persists for later sessions, yes?**

No on both counts. The `append-system-prompt` flag is purely additive: it adds instructions to the original system prompt and leaves Claude's default role unchanged. It is passed at invocation time and applies only to that invocation, so nothing is saved as a file across sessions. Cost is worth watching. The appended text increases input tokens, although prompt caching lowers that cost after the first request in a session. If your instructions ask for a longer or more verbose style, output tokens rise as well.